The self-review routine is a periodic task that the claude-tag-oncall README recommends as the last step of its rollout for @Claude in Slack. Its purpose is to feed corrections back into the oncall memory, the shared notes every channel reuses, through a person. The README's example prompt reads:

```
Every two weeks, review how alert handling went in this channel and suggest changes to the oncall
memory for a person to apply.
```